`editorMode`, `theme` and `spinnerTipsEnabled` are three keys in Claude Code's `settings.json` that adjust the terminal experience. Setting `editorMode` to `"vim"` gives the prompt Vim keybindings. The `theme` value `"light-daltonized"` picks the colorblind-friendly light theme. With `spinnerTipsEnabled` set to `false`, the tips that rotate under the spinner are hidden.

```json
{
  "editorMode": "vim",
  "theme": "light-daltonized",
  "spinnerTipsEnabled": false
}
```